Mei's script that lists files touched by shell commands worked yesterday in auto mode. Today, in a different permission mode, it receives nothing from Claude Code even though commands clearly modified files in her Git repository.

Her script is a `PostToolUse` hook reading `tool_response.bashEditDiff`, a best-effort, public beta record of changed files that requires Claude Code v2.1.269 or later. Whether the record exists depends on the `bashEditDiffEnabled` setting. When that setting turns recording on, Claude Code records in every permission mode. Otherwise it records only in auto mode and `bypassPermissions` mode, and only when Claude Code directs Claude to edit files through Bash.

Mei should turn recording on with `bashEditDiffEnabled`, checking the setting's reference entry for which files can set it. Setting it to `false` turns recording off. Background and read-only commands carry no diff.